**Q: Starting a raw recording with the Zoom Meeting SDK fails with what looks like a permissions error. Where do I begin?**

Begin with your platform and SDK variant. Raw data availability varies by platform, so the Zoom plugin's Meeting SDK forum-questions reference, in Anthropic's knowledge-work-plugins repository, says to always establish those two details and whether you are using raw-data APIs that are supported on that platform. If the failure really is permission-related, the reference gives two checks. First, confirm the required entitlements or features. Second, confirm the app permissions and OS permissions. Raw recording failing to start on permissions is one of the two common raw-data questions that the reference lists.